The `tfcompat` command, from the anthropics/terraform-provider-anthropic repository, has two forms:

```
tfcompat [-json] [-terraform PATH] [-work DIR] [-seeds FILE] OLD NEW
tfcompat serve CHECKOUT
```

The first takes two provider checkouts, OLD and NEW, along with four optional flags. The second, `serve`, takes a single checkout. Any path given to `-work` should be short, because the tool places Unix sockets in that directory and their paths must stay under about 100 bytes.